Priya runs endpoint security at a logistics firm. Employees install AI tools, plugins and MCP servers on their laptops faster than her spreadsheet can track them, and leadership now wants to roll Claude out to everyone without losing oversight.

Bloom Security fits this job. It is an endpoint security platform that gives security teams visibility and governance over every AI tool, plugin and MCP server in their organization. Its integration with the Claude Compliance API, which passes Claude activity to security tools, deepens that coverage into every session, file and configuration change across every user.

The Compliance API is available to Claude Enterprise plans and Claude Platform customers. On Claude Enterprise, Priya asks the Primary Owner to enable it under Organization settings > API, gets an access key created on that page, and follows the Bloom Security setup guide.